**Weird one: I told Claude Opus 4.8 to add a docstring to the first function in a file, and it left the other five alone. Shouldn't it have guessed I wanted them all?**

No, this is expected. Claude Opus 4.8 reads prompts literally and explicitly, and it does so most strongly at lower levels of the effort parameter, the setting that trades capability for speed and cost. An instruction about one item is not silently extended to other items, and requests you never made are not inferred.

State the scope whenever you want wide coverage. In your case, say "Add a docstring to every function in this file." For a document, the equivalent is "Apply this formatting to every section, not just the first one".